**The `sizes` field of an MCP `Icon`**

`sizes` is an optional field of the `Icon` object in the Model Context Protocol (MCP) specification 2026-07-28. Its value is an array of strings that specify the icon's size. A single size is written `["48x48"]`, multiple sizes are written `["48x48", "96x96"]`, and a scalable format such as SVG uses `["any"]`.